`clear_at_least` is a parameter of the Claude API's `clear_tool_uses_20250919` edit (tool-result clearing, beta `context-management-2025-06-27`). It ensures that a minimum number of tokens is cleared each time clearing fires. The reason is prompt caching: clearing invalidates cached prompt prefixes and incurs cache write costs, so each firing should free enough tokens to justify that. This Python entry for the `edits` array of `context_management` sets the minimum to 10,000 input tokens:

```python
{
    "type": "clear_tool_uses_20250919",
    "trigger": {"type": "input_tokens", "value": 30_000},
    "keep": {"type": "tool_uses", "value": 4},
    "clear_at_least": {"type": "input_tokens", "value": 10_000},
}
```